# The Claude Holiday 2026 usage promotion

Anthropic's Holiday 2026 usage promotion is a limited-time thank-you that makes Claude usage go twice as far on Pro, Max, Ultra, Team and seat-based Enterprise plans. It opens on December 21, 2026 at 11am PT and closes on January 3, 2027 at 4pm PT, when usage returns to counting at its usual rate. The 2x applies automatically.

## How the doubling is measured

Activity during the offer counts half as much toward a plan's five-hour and weekly limits. The start of the offer does not wipe those limits. Earlier usage stays on the usage bar, which then fills at half speed, and a person who is already at a limit sees it reset as usual. Verified Ultra accounts have no five-hour limit, so for them the offer acts on the weekly limit.

## Who qualifies

Eligibility depends on a creation cutoff of December 21, 2026 at 10am PT, one hour before the offer opens. On Pro, Max or Ultra, the personal Claude account must have been created before the cutoff, though the subscription may begin during the offer. For a seat on a Team or seat-based Enterprise plan, the organization must predate the cutoff, and the person may join during the offer. Subscribers who pay through the App Store or Google Play qualify. The offer can take a few minutes to appear, and Anthropic may close it to new subscribers early.

## Who is left out

The promotion does not cover Free plans, usage-based Enterprise plans, HIPAA-enabled Enterprise organizations, or Enterprise plans for government agencies, public schools and public universities. Anthropic may also leave out accounts flagged for possible abuse. A user who believes Anthropic got it wrong can contact Support.